Tobias, a backend engineer at a travel startup, is moving to another team, and his manager Hye-jin wants to know which Claude API keys he set up so that someone else can look after them.

Her question is about who made each key. The List API Keys endpoint of the Claude API, `GET /v1/organizations/api_keys`, answers it with the optional query parameter `created_by_user_id`, which filters by the ID of the User who created the key:

```bash
curl "https://api.anthropic.com/v1/organizations/api_keys?created_by_user_id=user_01WxYzAbCdEfGhJkMnPqRsTu" \
    -H 'anthropic-version: 2026-10-21' \
    -H "Authorization: Bearer $ANTHROPIC_API_KEY"
```

A second filter, `principal_ids[]`, answers a different question. It selects by the user or service account that the key acts as, not by its creator. For keys that Tobias made, Hye-jin uses `created_by_user_id`; for keys that act as Tobias, she uses `principal_ids[]`.